**`egressProxyUrl` and `egressProxyPacUrl`**

`egressProxyUrl` and `egressProxyPacUrl` were added for third-party (3P) deployments in Claude Desktop v1.44121.1 on 2026-09-02. They routed the app's and the agent's traffic through a corporate HTTP proxy, or let a PAC file choose the proxy per request, instead of following the operating system's proxy settings. On macOS and Windows, Cowork's workspace followed the pinned proxy too. Both keys were read from device management or the local configuration file only. With both set, the PAC file won.